**whoami equivalent for ant?**

*Need org + workspace of current login. Which subcommand?*

Use `auth status`:

```bash
ant auth status
```

It confirms which organization and which workspace the `ant` CLI, the command-line tool for the Claude API, is logged in to. Read the output for warnings as well as names: when an environment variable is overriding the login you made with `ant auth login`, `ant auth status` says so. The check is also useful before you send `curl` requests with a token from `ant auth print-credentials --access-token`, because that is a separate command whose job is to print the active profile's access token.